Tomás has written a long note on how his museum's exhibit pages should look, and he wants somewhere to keep it so that Claude reads it only when the work calls for it. What fits is a Claude skill. Anthropic's November 12, 2025 article "Improving frontend design through Skills" defines a skill as a document, often markdown, that contains instructions, constraints and domain knowledge. It is stored in a designated directory, and Claude reaches it through simple file-reading tools. The benefit is timing: Claude can load the information it needs dynamically at runtime, building up its context progressively instead of taking in everything upfront. For Tomás, that means saving his note as such a document in the skills directory and making sure Claude has tools to read files there.